**Anthropic TypeScript SDK 1.14.0**

Google-managed data controls came to the Anthropic TypeScript SDK in version 1.14.0, released on 2026-11-24, and they were added in two places: for Google Cloud projects and for user profiles. That version also brought support for three compliance review resources, namely cases, notices and items.